**Q: Our evaluation notes list results for "Sonnet 5", "Sonnet 5.5" and "Sonnet 4.6", but nobody wrote down the API strings. I'd like to rerun them. Are 5 and 5.5 even separate models?**

They are separate, and each of the three Claude Sonnet versions has its own model ID. Sonnet 5.5 is `claude-sonnet-5-5`, Sonnet 5 is `claude-sonnet-5`, and Sonnet 4.6 is `claude-sonnet-4-6`. Take care not to substitute `claude-sonnet-5-6`, which is Sonnet 5.6, the model that an unversioned "sonnet" refers to. Before the rerun, you can pull each model's display name and limits from the Models API with the Python SDK:

```python
for model_id in ["claude-sonnet-5-5", "claude-sonnet-5", "claude-sonnet-4-6"]:
    m = client.models.retrieve(model_id)
    print(m.id, m.display_name, m.max_input_tokens, m.max_tokens)
```